**Why isn't my code execution response just one piece of text?**

*New to the Claude API. I added the code execution tool and assumed I would get a single answer string back. Instead there is a list of blocks with different types. What are `text` and `server_tool_use`?*

A response that uses code execution interleaves text with tool blocks, so expect a mix. Each `text` block holds Claude's explanation. Each `server_tool_use` block shows what Claude is doing with a server-side tool, meaning a tool that runs on Anthropic's infrastructure instead of in your application.

You don't execute anything for code execution on your side. To process the response, loop over the blocks and branch on their type: read `text` for the explanation and `server_tool_use` for the activity. Tool result blocks, such as `bash_code_execution_tool_result`, are mixed into the same list.